**Q: `groupSegmentId` vs `memberSegmentId` in the Common Room watchlist skill: which goes where?**

It depends on what the segment holds. According to the skill, a segment in `Me.segments` contains either contacts or organizations.

Account queries are scoped with `groupSegmentId`. To find contacts at those accounts, the Contact filter nests an Organization group (`target` "Organization") that carries `groupSegmentId`.

The `memberSegmentId` filter only matches a segment that holds contacts, such as a champion list. If one of these queries comes back empty, the skill tells Claude to check the segment's `entityCount` before it reports that nothing changed.